**Q: For my Claude Code plugin's hooks/hooks.json, I just list PreToolUse and Stop at the top level of the file, correct?**

A: Not for a plugin. According to the hook-development skill in the plugin-dev toolkit, a plugin's `hooks/hooks.json` uses a wrapper format. The events, such as PreToolUse, Stop and SessionStart, go inside a `hooks` field, and that field is required. A `description` field can sit beside it with a brief explanation of the hooks, but it is optional.

```json
{
  "description": "Brief explanation of hooks (optional)",
  "hooks": {
    "PreToolUse": [...],
    "Stop": [...],
    "SessionStart": [...]
  }
}
```

The skill calls this the plugin-specific format. Events placed directly at the top level belong to the format it gives for user settings in `.claude/settings.json`.